A refusal, in an eval of a Claude application, is a graded outcome and not an error. The harness records refusals as their own metric. Keeping that metric separate prevents two different kinds of zero from being summed: refusal-zeros, where the model declined the request, and capability-zeros, where it attempted the task and got it wrong.